Confirming that customer requests to the Claude API actually carry an ID is a task of its own. It comes after the earlier work of creating a profile for every end customer, that is, every customer using Claude through the organization's product or platform, and sending the profile's ID on each request made for that customer. Creation with attribution, then verification: these are steps one and two of user profile setup.